After a laptop swap, a veterinary clinic's appointment-reminder script still finds a Google Cloud project for its Claude calls, though nobody configured one on the new machine. The script is Python and builds `AnthropicGoogleCloud()` with no arguments.

That beta client belongs to Claude Models on Google Cloud (Anthropic managed), the Anthropic-operated Claude API reached through a Google Cloud project. Without a constructor value, its SDK clients look for the project ID in a fixed order. `ANTHROPIC_GOOGLE_CLOUD_PROJECT` comes first and `GOOGLE_CLOUD_PROJECT` second. With both unset, the client falls back to the project reported by Application Default Credentials, the mechanism that supplies its Google access token. The fallback works only when the credential type carries a project.

To stop depending on the fallback, the developer names the project with the variable that is read first:

```bash
export ANTHROPIC_GOOGLE_CLOUD_PROJECT="vet-reminders"
```